**Flag versus environment variable when a duration cap is overrun**

Duration flags and their paired `_MS` environment variables on the Claude Code self-hosted runner (public beta on Team and Enterprise plans) react differently to a value that overruns its cap. With the flag, startup fails with an error. With the variable, the runner doesn't reject the value and clamps it to the runtime's 32-bit timer ceiling, roughly 24.85 days. The `--*-min` flags cap at 10080 minutes, so this value makes startup fail:

```
--release-idle-session-min 20000
```